**Q: Which settings does a Claude Tag Slack channel expose in Terraform, and who wins when several levels set the same one?**

The `settings` attribute of `anthropic_beta_claude_tag_slack_channel`, a data source in the Anthropic Terraform provider, has six read-only members: `enabled`, `environment_id`, `guest_policy`, `instructions`, `model` and `reply_mode`.

For four of them, the nearest settings level that sets the value decides. Those are `enabled` (whether Claude is on), `environment_id`, `guest_policy` and `model`.

The other two follow their own rules. `instructions` add up, with the text of every level that sets them joined broadest first. A `reply_mode` is stored only by a channel, and no settings level passes one on. To see the values that apply once the levels above the channel are counted, set `include_inherited` to `true`.